**Getting recorded calls written up without asking each time**

A team that wants every recorded call turned into notes and filed tasks starts with the project channel that receives the recorder's transcripts. The team's tracker gets connected to that channel. After the connection is in place, someone assigns the write-up as an ongoing job rather than a single request. In Claude Tag, that ongoing job is called a standing responsibility, and it comes second, after the tracker connection.